**Choosing an editor for Claude Code in a container**

Plain Vim has no part in the workflow where an editor connects to a Docker container that holds Claude Code, whereas Cursor, VS Code, a JetBrains IDE and GitHub Codespaces do. The deciding property is support for the Dev Containers spec, which lets the editor make that connection. The location of the container is flexible, since either your local machine or a cloud host like GitHub Codespaces can run it. The Docker container at the center of this arrangement is the development container, or dev container.